**I'm writing up a Claude cost-reduction project for my team's slide deck. Any rule about where the savings and score numbers should come from?**

Take both from the confirm, meaning the fresh repeat runs of the winning configuration whose pass conditions you registered in advance, and report their means. The selection round, where you compared model and effort combinations to pick a winner, should not supply the headline, and neither should the best-looking end of a spread. In one measured migration of a Claude-powered app on a very hard eval, the cheapest selection pass showed savings of 50% and 48%, while fresh-run means gave 46% and 43%. Quality shifted too: the winner scored 11 of 20 at selection, then 11, 6 and 11 on the confirm.